Over several weeks, Annika has tuned a server entry in the MCP Inspector. Now she wants to pull in her VS Code MCP setup, which happens to contain a server with the same id, and she hesitates in case her tuned entry is replaced or her whole list is swapped out.

An import through **Add Servers** on the Servers screen merges into the active catalog, which is the Inspector's writable server list. When an imported server's id is already taken, the decision is hers, and there are three options: overwrite, skip or rename.

Annika can overwrite if the VS Code definition is the one she now wants, skip if her tuned entry should stand and the incoming one is unnecessary, or rename if she wants both side by side. Should she prefer to leave the catalog untouched altogether, launching with `--config` against the other client's file serves it read-only.